To keep the Microsoft 365 refresh token with the OS sign-in broker at all times, a third-party (3P) Claude Desktop deployment can rule out the browser fallback, so sign-in simply fails whenever the broker is unavailable. Any on-disk token cache from a previous browser sign-in is removed as well. This is the `required` value of `microsoftAuthBroker`, new in v1.49585.0 (2026-09-08). Administrators should wait until all devices run that version or newer, because older versions read `required` as `disabled` and use browser sign-in only.